**The final quiz in AI Fluency for educators**

AI Fluency for educators is a course on Claude Academy, and its last step is a course quiz. The quiz is short. It asks 6 questions, and Claude Academy lists it as taking about 5 minutes. A learner passes by scoring 80% or higher.

The questions look back over the course material and draw on three connected areas:

1. **The 4D Framework itself.** The quiz returns to this framework from the course, and the other two areas are applications of it.
2. **Course design and learning objectives.** The quiz asks how the 4D Framework applies when an educator designs a course and sets out its learning objectives.
3. **Assessments and learning materials.** The quiz also asks about the part that the 4D Framework plays when an educator develops assessments and learning materials with AI.

Two of these three areas concern the framework in use. A learner who can recall the 4D Framework but has not considered how it bears on planning a course, or on building an assessment with AI, has reviewed only part of what the quiz covers.

The size of the quiz matters for preparation as well. Only 6 questions span all three areas, and the pass mark is 80%, so a review before starting should take in the framework and both of its applications to teaching.